An accountant reviewing a draft stock report wants to trace every cost line from sales down to profit, over a decade, and a six-row summary is too thin. Table 2 in Task 5 (Report Assembly) of the initiating-coverage skill answers that need. The skill belongs to the equity-research plugin in Anthropic's anthropics/financial-services GitHub repository. Table 2 is the full income statement. Claude is told to use its XLSX skill, which reads Excel files, to open `[Company]_Financial_Model_[Date].xlsx`, read the entire `Income Statement` tab and extract all line items, 40-50 rows. The columns cover the historical years 2020A-2024A and the projected years 2025E-2029E. All margins and growth rates are included. This is wider than the Page 1 summary table, which spans only 2022A through 2027E.